Henrik manages the Macs at a design agency and already pushes a small device profile for the desktop Claude app. The agency now wants its main settings edited in a browser, and he wonders whether the profile has to go first.

It depends on what the profile holds. For Claude Desktop on third-party (3P), an MDM profile can sit alongside the Enterprise Admin Console, where administrators edit configuration on claude.ai. If the profile contains only keys classed as app-behavior keys, the console's configuration applies. The exception is the set of keys that Claude Desktop takes from the profile alone, which the console's configuration doesn't decide. Henrik should check each key in his profile. Any key outside the app-behavior group changes the outcome, and a key that restricts the deployment mode makes the app ignore the console.